**Low, medium and high complexity options for Zoom App state sync**

Keeping every participant's view of a shared Zoom App in step can be done at three levels of complexity, according to the Collaborative Apps guide in the Zoom plugin for Claude (Anthropic's knowledge-work-plugins repository). The low-complexity option suits simple state such as counters and is called SDK messaging. The medium option suits polls, games and dashboards and is called server relay. For text editors and whiteboards there is a high-complexity option named CRDT sync.